**Zoom Video SDK on Android: what's the build order?**

The Android Video SDK overview in the Zoom plugin, a partner-built Claude plugin in Anthropic's knowledge-work-plugins repository, gives a primary implementation path of four steps:

1. Your backend generates a short-lived Video SDK token using the Video SDK Key/Secret.
2. The Android app initializes the SDK and joins a session by `sessionName` plus that token.
3. The app binds SDK events to UI state.
4. The app starts and stops media explicitly, and cleans up SDK resources on leave.

Only the first step runs on the server. The remaining three belong to the Android app, from initialization through cleanup when the user leaves the session.